Ahmed, a freelance product designer, keeps three messy folders on his laptop: notes about his clients, articles he is studying, and the critique criteria he uses to judge his own drafts. He wants Claude to know this material without pasting it in every time.

Each folder maps onto a typical use of Projects in the Claude apps. A project stores knowledge that Claude references, and example uses include a customer hub, a research buddy and a feedback generator. Ahmed's client notes can become a customer hub, his articles a research buddy, and his critique criteria the reference material for a feedback generator. He uploads each folder's files to its own project, and Claude draws on them across every conversation within that project. A fixed step-by-step procedure would be a better fit for a Skill, the feature that defines processes Claude executes.